# Decision guide: what to send when a replacement session takes over

A session in Claude Managed Agents that reaches `terminated` cannot be used again, so unfinished work moves to a new one. The `initial_events` field on the create call decides how the new session begins. Match your case below.

**You hold a tool answer meant for the old session.** Leave it out as an event. `user.tool_result`, `user.custom_tool_result` and `user.tool_confirmation` are all rejected in `initial_events`, because the new session has had no agent turn. Do not lead with `user.interrupt` either, as no turn exists to be stopped.

**You can state the remaining task in words.** Send it as a `user.message`, whose `content` is a list of content blocks. In Python:

```python
session = client.beta.sessions.create(
    agent=AGENT_ID,
    environment_id=ENVIRONMENT_ID,
    initial_events=[
        {"type": "user.message", "content": [{"type": "text", "text": "Review the auth module."}]},
    ],
)
```

**The work is defined by an outcome.** Include exactly one `user.define_outcome` and give it a `rubric`. There is no need to create the session first and send the outcome event second, because this one request starts the outcome-driven session.

**A person should decide the next step.** Omit `initial_events`, or pass an empty list, which the platform treats identically. The session is registered in `idle` and does nothing until it receives input. Its sandbox is provisioned at the point the session first needs it.

Watch for the empty case arising by accident. If your code filters the old session's events down to the permitted types and nothing survives, the create call behaves as though the field were absent, and the replacement sits idle.